# Problem set with solutions: tool use token arithmetic on Claude Sonnet

These exercises concern the system prompt that the Claude API automatically adds to requests that use `tools`. Assume that each request provides at least one tool. `tool_choice` is the request setting whose values fall into two groups here: `auto` or `none`, and `any` or `tool`.

**Problem 1.** A service sends 10,000 requests with `tool_choice` `auto` and moves from Claude Sonnet 4.6 to Claude Sonnet 5. How many system prompt tokens does it save?

*Solution.* Claude Sonnet 4.6 uses 497 tokens and Claude Sonnet 5 uses 354. The difference of 143 gives 1,430,000 tokens.

**Problem 2.** Can 354 serve as the constant for every Claude Sonnet model?

*Solution.* It cannot, because the size belongs to a model version rather than a family. With `auto` or `none`, Claude Sonnet 5.5 takes 286 tokens and Claude Sonnet 5.6 takes 285.

**Problem 3.** The Claude Sonnet 5 service switches 2,000 requests to `any`. What does that add, and which other models show the same step?

*Solution.* The prompt goes from 354 to 474 tokens, a rise of 120, or 240,000 tokens in total. Claude Opus 4.8 (290 to 410), Claude Opus 5 (286 to 406) and Claude Haiku 5.5 (286 to 406) also rise by 120.

**Problem 4.** A developer doubles the length of every tool description. Does the 354 figure cover the longer text?

*Solution.* It does not. Descriptions count under the `tools` parameter along with tool names and schemas. That parameter, the `tool_use` blocks in requests and responses, and the `tool_result` blocks in requests are all extra tokens that the per-model figure leaves out.